Reg BI appears in the SEC compliance checklist of Anthropic's Claude for Financial Advisors plugin among the rules for broker-dealer activity, including that of dual registrants (firms that are both a registered investment adviser and a broker-dealer). It governs recommendations to retail customers made in a broker-dealer capacity. The checklist, a July 2026 snapshot, lists its Disclosure, Care, Conflict of Interest and Compliance obligations and checks that Form CRS was delivered.